**Zoom Video SDK web: what cleanup goes in my unmount hook?**

Two calls, in this order: leave the session, then destroy the client. That is the cleanup pattern for `@zoom/videosdk` in the framework-integrations guide of the Zoom plugin, a partner-built plugin in Anthropic's knowledge-work-plugins repository.

```typescript
// Cleanup on unmount
await client.leave();
ZoomVideo.destroyClient();
```

Here `client` is the object returned by `ZoomVideo.createClient()`. Note that `leave()` is awaited on the client instance, while `destroyClient()` is called on `ZoomVideo` itself. The guide lists this among the patterns common to all frameworks, and its Vue 3 example puts both calls inside `onUnmounted`, guarded by a check that the client exists.